**Q: If I've already polished a design down to the pixel, does Figma expect me to throw it out and let AI redo it?**

No. Holly Li, product manager for Figma Make, stated the team's design philosophy in Anthropic's case study as "AI should meet designers where they are." A designer who has already crafted the perfect design shouldn't have to start over, she said, and "Claude adds the interactivity while respecting every pixel you've placed." Li also described how generation from a prompt had improved as Claude was updated: "A prompt now generates sophisticated designs with gradients, varied typography, and thoughtful motion."